# Diagnostic guide: why has my Managed Agents session gone quiet?

When a Claude Managed Agents session stops producing visible progress, its most recent webhook (beta) narrows down the cause.

**Last event: `session.budget_reached`.** The session hit its budget and paused. A budget amount is expressed in cents, so "500" is $5. Each budget value fires this event one time at most. If you change the budget, the event is armed again and can fire for the new value.

**Last event: `session.status_idled`.** The agent needs input, such as approval for a tool permission or a new user message.

**Last event: `session.status_rescheduled`.** A transient error occurred, and the session is retrying by itself.

**Last event: `session.status_terminated`.** The session ended through an unrecoverable error or was archived.

**Last event: `session.thread_idled`.** One agent in a multiagent interaction is waiting for input. A `session.thread_created` event marks a thread opening, which happens when an additional agent called by the session's agent starts work or when the session's advisor is consulted. `session.thread_terminated` marks a child thread that was archived or ran out of retries. Each thread of a workflow run sends these three events too.

**Last event: `session.status_run_started`, then nothing.** This event accompanies each transition to `running`. If the agent uses async tools, a call may be waiting for your answer while the status remains `running`, in which case `session.status_idled` might never arrive for it. Watch the session's event stream and answer those calls as they arrive.

When comparing webhook logs with stream logs, match `session.status_run_started` to the stream's `session.status_running`, and `session.status_idled` to `session.status_idle`.